**Q: I'm not a software developer by title, but I use Claude Cowork a lot and run a local meetup. I figured the Ambassador program was developers only. True?**

It isn't limited to developers. Anthropic states that the Claude Community Ambassadors program doesn't require a developer title. What applicants should have is meaningful experience with Claude Code or Claude Cowork and a track record of community involvement. Heavy Claude Cowork use and running a local meetup speak to both of those expectations. A job title isn't the test; Anthropic looks at hands-on experience with one of those two products and evidence that the applicant has been involved in a community.